**Q: I raised `API_TIMEOUT_MS` to 30 minutes, yet non-streaming requests in Claude Code still die after five or six minutes. What am I missing?**

A second timer. A non-streaming attempt in Claude Code ends at its request timeout or at the body idle timeout, whichever comes first.

The request timeout is `API_TIMEOUT_MS` when you set a positive value, and otherwise 300 seconds in a local session. That is the limit you raised.

The body idle timeout, on connections where it runs, by default ends the attempt after 5 to 6 minutes without a response, however high you set `API_TIMEOUT_MS`. The timing you describe matches this one, and a larger `API_TIMEOUT_MS` doesn't extend it.